A reschedule proposal from the daily-production-report skill, in Anthropic's Claude for Manufacturing plugin, must contain four parts. The first is the move, together with the changeover it implies. The second is what the move displaces, the third is what still misses, and the fourth is what was checked and what was not. The skill's reference file, `reschedule-scope.md`, says that a proposal missing any of them "is not actionable and should not be offered."